Which team's Cowork habit is the priciest? A developer at a garden-supplies retailer has been asked for a ranking and already downloads Claude Enterprise session transcripts through the Compliance API, so she scans the responses for a spend or token field.

There isn't one. Session transcripts hold user prompts, assistant responses, and tool calls and results, and they contain no token usage, cost, or latency data. That is true of local sessions, which run on users' machines, and of remote sessions, which run in the cloud.

The ranking should draw on the Claude Enterprise Analytics API, where token usage and cost are available. The transcript export remains the tool for seeing what was said in a session.